**"Your receipt from Anthropic." emails**

"Your receipt from Anthropic." is the subject line on the invoice emails that Anthropic sends for Claude Pro, Max, and Ultra subscriptions purchased on the web. Every invoice is emailed automatically to the billing email address on the subscription. Searching that inbox for the subject line brings up invoices that were sent earlier.